**Q: If I let my AI agent build campaigns through Extuitive's Lena plugin, the ads go live the moment they're created, right? That makes me nervous.**

No. According to its Claude marketplace listing, every ad that Lena builds arrives in a paused state, ready for review. The listing's wording is: "Bulk-upload ad creative and build campaigns from your AI agent. Every ad lands paused, ready to review." In practice, you can have your agent upload a large set of creative at once through Lena and assemble campaigns from it, and the resulting ads sit paused so that you can look them over. Lena, made by Extuitive, works with paid social on Meta, which covers Facebook and Instagram.